# Design note: launching Claude Code from an evaluation harness

An evaluation harness runs Claude Code many times with no person watching. This design combines three CLI flags in print mode, the non-interactive mode selected with `-p`:

```bash
claude --restricted -p --permission-prompts none --no-session-persistence "query"
```

**Tool surface.** `--restricted` is the mode intended for evaluation harnesses and needs Claude Code v2.1.248 or later. It takes away WebFetch and the built-in tools that run commands or code. A task that needs one of them back can list that tool individually in `--tools`.

**File and settings scope.** In restricted mode, built-in file tools can reach only the working directories and some of Claude Code's own files. The only settings loaded are managed settings and those given through `--settings`. The mode refuses the `bypassPermissions` permission mode, and it refuses new cloud sessions.

**Known gap.** Restricted mode does not stop all command execution. Hooks, plugins and MCP servers that the harness passes with flags remain able to run commands.

**Unanswered prompts.** By default (`host`), `--permission-prompts` hands permission prompts to the Agent SDK host or to the MCP tool named in `--permission-prompt-tool`. This harness has neither, so it passes `none` and Claude Code denies the prompts.

**Transcripts.** Trials are never continued, which makes `--no-session-persistence` suitable. It works only in print mode and leaves the transcript unwritten, at the cost of making the session impossible to resume. Some session files are saved to disk regardless.